# How to Handle Audio In and Out with Virtual Devices in the Zoom Video SDK for Linux

The Linux API reference in the Zoom plugin (anthropics/knowledge-work-plugins) lists two virtual audio devices: `IZoomVideoSDKVirtualAudioSpeaker`, a virtual speaker for headless use, and `IZoomVideoSDKVirtualAudioMic`, a virtual microphone for injecting audio.

**1. Implement the speaker's three callbacks.** Mixed, one-way and shared audio each arrive separately, and only the one-way callback also passes the user.

```cpp
virtual void onVirtualSpeakerMixedAudioReceived(AudioRawData* data_) = 0;
virtual void onVirtualSpeakerOneWayAudioReceived(AudioRawData* data_,
                                                IZoomVideoSDKUser* pUser) = 0;
virtual void onVirtualSpeakerSharedAudioReceived(AudioRawData* data_) = 0;
```

**2. Read the `AudioRawData` object.** Take the 16-bit PCM samples from `GetBuffer()` and their size in bytes from `GetBufferLen()`. Check `GetSampleRate()` for the rate in Hz and `GetChannelNum()` for mono (1) or stereo (2). The `unsigned long long` timestamp comes from `GetTimeStamp()`.

**3. Implement the microphone's four callbacks.** `onMicInitialize(IZoomVideoSDKAudioSender* sender)` supplies the sender. The others are `onMicStartSend()`, `onMicStopSend()` and `onMicUninitialized()`.

**4. Send audio through the sender.** The call takes the data, its length and the sample rate:

```cpp
virtual ZoomVideoSDKErrors Send(char* data,
                               unsigned int dataLength,
                               int sampleRate) = 0;
```

**5. Know the media error codes.** `Send` returns a value of the SDK's error enum, `ZoomVideoSDKErrors`. That enum has two audio codes, `ZoomVideoSDKErrors_Session_Audio_Error` (4001) and `ZoomVideoSDKErrors_Session_Audio_No_Microphone` (4002). Grouped with them are two video codes, `ZoomVideoSDKErrors_Session_Video_Error` (5001) and `ZoomVideoSDKErrors_Session_Video_Device_Error` (5002).